**`tool_result`-only messages: a programmatic tool calling pitfall**

`tool_result` blocks are the sole permitted content of the user message that answers a pending programmatic tool call on the Claude API. Programmatic tool calling applies to a tool that sets `AllowedCallers`, and in the Anthropic Go SDK its pending call is a `ToolUseBlock`. A block made with `anthropic.NewTextBlock`, or a block of any other type, must stay out of that message. The same request also has to pass the container id.